**The evaluator prompt in the Claude Cookbook "Tool evaluation" notebook**

A tool evaluation measures how well an agent can use a set of tool definitions. The Claude Cookbook notebook "Tool evaluation", published on September 10, 2025, does this in Python with the `anthropic` SDK and the model `claude-sonnet-4-6`. Tasks come from an evaluation file, and agents run them independently with whichever tool definitions are under test.

Every agent gets the same system prompt, stored in the constant `EVALUATION_PROMPT`. It obliges the agent to use the available tools and to return three tagged parts.

The `<summary>` part is an account of the work. It must cover the steps taken, which tools were used, in what order and why, the inputs passed to each tool, the outputs that came back, and how the agent reached its response.

The `<feedback>` part is a critique of the tools. The agent comments on whether tool names are clear and descriptive, whether input parameters are well documented and required ones distinguishable from optional ones, and whether descriptions match what the tool does. It also reports errors, such as a tool that failed to execute or returned too many tokens. Suggestions have to be specific and actionable, each with an explanation of why it would help.

The `<response>` part holds the final answer and goes last. The prompt asks for a concise answer that addresses the question directly: only the number for a numeric result, only the ID for an ID, and the exact requested text for names or text. An agent that cannot solve the task is told to return `<response>NOT_FOUND</response>`.